**New to MCP here. Our company already has a central login system for employees. Has anyone designed a way for MCP clients to get authorized through that?**

Yes. SEP-990, a Model Context Protocol (MCP) proposal created on 2025-06-04, describes an extension for this situation. Its aim is secure, interoperable authorization of MCP clients inside corporate environments, and it builds on the enterprise identity infrastructure that the organization already runs. Your central login system plays the role of the identity provider, or IdP, in that design: users log in there, and it evaluates policy before the client can obtain an MCP access token.

The proposal's status is Final, and its text is a historical record of the accepted design. Later protocol changes aren't in it, so check the current MCP specification and changelog for the requirements.